**Long string values in a streamed JSON output**

Long string values get finer-grained delivery than the rest of a streamed Claude JSON output (`output_config.format`), which otherwise arrives one key and value at a time. Past its first 200 bytes, such a string usually arrives word by word. Two platforms are exceptions: on Amazon Bedrock and on Claude Models on Google Cloud (Google managed), any long string can arrive all at once.